A furniture retailer writes product descriptions through message batches on the Claude API, and its Go admin tool needs two views. The monthly report must cover every batch, while a small status widget only needs one chunk of results. The developer started writing a single loop with flags to serve both.

The Anthropic Go SDK already has a method for each job, because list endpoints are paginated, meaning results arrive in pages. `.ListAutoPaging()` methods return an iterator over the items of all pages and fetch further pages as needed, which suits the report. `.List()` methods fetch one page and return a standard response object with helpers such as `.GetNextPage()`, which suits the widget.

```go
params := anthropic.MessageBatchListParams{Limit: anthropic.Int(20)}

iter := client.Messages.Batches.ListAutoPaging(context.TODO(), params) // all pages
page, err := client.Messages.Batches.List(context.TODO(), params)      // one page
```

Check `iter.Err()` after iterating, and check `err` from the single-page call.